Claude for Google Workspace, the beta extension that puts a Claude sidebar in Google Docs, Sheets, and Slides, does not appear in Word, Excel, or PowerPoint files, even when they are opened in Google's editors. Google doesn't support extensions in those files. To use Claude on one, convert it first with File > Save as Google Docs, Save as Google Sheets, or Save as Google Slides, and then open Claude in the new file.